List Federation Rules in the Claude API can be called with curl as shown here:

```bash
curl https://api.anthropic.com/v1/organizations/federation_rules \
    -H 'anthropic-version: 2026-10-21' \
    -H "Authorization: Bearer $ANTHROPIC_API_KEY"
```

The request is a GET that returns the federation rules in your organization. Despite the variable name `$ANTHROPIC_API_KEY`, the bearer credential must be an OAuth access token with the `org:admin` scope, because Admin API keys are not accepted.